**Our Owner added the new CA to the tunnel. What do I run in the clusters now? We deploy with Helm.**

For a Claude Enterprise MCP tunnel that uses a certificate authority (CA) and key you supplied, repeat three actions in each cluster. From the directory holding the new files, create a Secret with a name you haven't used:

```bash
kubectl -n mcp-tunnel create secret generic tunnel-ca-next \
  --from-file=ca.crt --from-file=ca.key
```

Next, write down the current value of `certificates.caSecret` and change it to the new name. Then run setup by upgrading at your recorded chart version and digest:

```bash
helm upgrade mcp-tunnel \
  oci://us-docker.pkg.dev/anthropic-public-registry/charts/tunnel:<chart-version>@<chart-digest> \
  -n mcp-tunnel \
  -f values.yaml \
  --set setup.force=true
```

This puts the new certificate in service, and `helm rollback` won't reverse it. Swap in your install's name if it isn't `mcp-tunnel`.